**Correcting something Claude remembered wrongly**

A marketing team moved its launch date, and the department head suspects that Claude Tag still has the old date saved, because it keeps coming up in the channel. Her workaround has been to restate the new date in every request.

The **Memory** tab of the Claude Tag **Activity** page lets her check directly. The page opens for Owners of the Claude organization, at `claude.ai/admin-settings/claude-tag/audit` or through **Claude Tag** and then **Activity** in the admin settings sidebar. The tab shows the memory files of each scope, a scope being a workspace or a channel, so she can read what Claude has saved for the marketing channel or its workspace.

Owners can also edit or delete entries on this tab. If she finds the outdated date there, she can change the entry or remove it.